**404 on the Claude Academy enrollments endpoint**

A 404 from the Admin API's `GET /v1/organizations/academy/enrollments` has two possible causes, and the error looks the same for both, so check each one. First, the key may be for a parent organization; use a key created in claude.ai in the organization whose Claude Academy enrollments you want. Second, your organization may have HIPAA readiness enabled; there is no fix, because the endpoint isn't available to your organization.